When a sales director hears about software that pursues customers by itself, her first questions are who writes its steps and what is left for people to do. The pilot run by Cox Communications and Accenture, described in Anthropic's June 29, 2026 case study, gives one answer. The team chose not to script every step of its agentic go-to-market system and gave the agent room to define its own process. The agent tunes itself against goals like qualified-opportunity conversion and velocity, and persistent memory lets it carry lessons forward. People keep a defined role, though a different one from before: humans don't run the funnel; they validate, oversee, and audit it.